**Q: Will `/client-intake` in Claude for Law School Clinics tell me whether we should accept a new client?**

It won't. The README of Anthropic's Claude for Law School Clinics plugin states that `/client-intake` "Doesn't decide whether to take the case." The command runs a structured intake with four elements: templates for each practice area, cross-area issue spotting, conflict flags and triage. It is one of the commands students use after their start-of-semester onboarding. Like every output of the plugin, the intake it produces is a draft for student analysis and attorney review, and it serves as a starting point.